A government affairs attorney's team has not yet decided whether to file a comment on a proposed rule. She wants the question tracked, with a prompt before the window closes.

The gap-surfacer skill in the regulatory-legal plugin of Anthropic's claude-for-legal repository covers this with `gap_type: "comment-decision"`. It marks an ANPR (advance notice of proposed rulemaking) or NPRM (notice of proposed rulemaking) on which the team is still deciding whether to comment. For this type, the `due:` field holds the comment deadline. The typical reminder comes 21 days before that date. The skill describes this as tighter than the cadence for compliance gaps, which are typically reminded 30 days before due, because comment-drafting windows are short.